**Can Claude turn my portfolio review into a dashboard, or do I only get Word and PowerPoint files?**

Claude can build a dashboard. In the Create phase of Claude Academy's portfolio performance review workflow, the deliverable is an interactive artifact, which serves as the dashboard for the review. The example prompt starts with these words and then lists what to display:

```
Create an interactive artifact showing:
```

Create is the last of three phases, after Retrieve (pulling holdings data from FactSet) and Analyze. The same tutorial uses a Word document for an investment memo and PowerPoint for a competitive analysis, while the portfolio review ends in a dashboard suited to internal review or client reporting. The workflow assumes that the necessary integrations are enabled.